**Q: I assumed every outgoing MCP message needs an `id`. A colleague says the fire-and-forget ones don't have one. Who's right?**

Your colleague is. The Model Context Protocol (MCP) 2026-07-28 schema calls such a message a `JSONRPCNotification`: a notification that does not expect a response. It defines no `id` field at all.

```ts
interface JSONRPCNotification {
  method: string;
  params?: { [key: string]: any };
  jsonrpc: "2.0";
}
```

The required fields are `jsonrpc` with the value `"2.0"` and the `method` string, and `params` is optional. A `JSONRPCRequest`, the message type that does expect a response, has these same three fields plus a required `id` of type `RequestId`. That `id` is the only structural difference between the two types.